**We're picking a cloud for our Claude deployment. Is multilingual support limited to Anthropic's own API?**

No. Claude's multilingual support has stable status on every one of these platforms:

- Claude API
- Amazon Bedrock
- Amazon Bedrock (bedrock-runtime)
- Claude Platform on AWS
- Claude Models on Google Cloud (Anthropic managed)
- Claude Models on Google Cloud (Google managed)
- Microsoft Foundry

On all seven, it is available through the Messages API for all models. Managed Agents also has it always on, with availability listed for the Claude API, Claude Platform on AWS and the Anthropic managed Google Cloud offering. Whichever of these platforms you choose, handling non-English text is not a beta feature there.